A support engineer at a logistics firm gets tickets from the internal tools team that all read "403 when fetching our Slack workspaces." He has been sending one canned reply to every ticket and suspects that the failures are not all alike.

The team's tool calls List Slack Workspaces, the beta Claude Tag method of the Claude API at `GET /v1/organizations/claude_tag/slack_workspaces`. Four error codes are specific to this method, and every one of them uses HTTP status 403:

- `api_key_scope_missing`
- `claude_tag_writes_not_enabled`
- `compliance_configuration_restricted`
- `organization_level_scoped_api_key_required`

Since the status is identical in all four cases, the number 403 cannot separate them. The response body does, through the value of `error.details.error_code`. He should ask each ticket's author to paste that value and sort the tickets by it. General HTTP errors, which any Claude API method can return, are also possible on this call.